**Can't I just read today's dollars from `GET /v1/organizations/cost_report`? That's what our old script calls.**

That report can't show today. Anthropic's legacy Admin API cost report is daily, and it ends at the last UTC midnight. It also omits Priority Tier costs, which sets it apart from its sibling, `GET /v1/organizations/usage_report/messages`.

The one place to get same-day spend in dollars is `GET /v1/organizations/analytics/cost`, part of the beta Usage and Cost Analytics API. Even there you see today only up to the response's `data_refreshed_at`, the point where complete data ends. If your script reports "spend so far today", move that call to the analytics endpoint and display the `data_refreshed_at` value beside the total.